**How to run a vendor AI review with the ai-governance-legal plugin**

The vendor-ai-review skill belongs to the ai-governance-legal plugin in Anthropic's anthropics/claude-for-legal repository. To start it, give the command a vendor name or attach the contract:

```
/ai-governance-legal:vendor-ai-review openai-enterprise-agreement.pdf
```

The skill's description also says to use it when a user attaches vendor AI terms or says something like "review this AI agreement", "check OpenAI terms", "vendor sent an AI addendum" or "is this AI contract okay".

Once it starts, the skill directs Claude through these stages:

1. **Load the practice profile.** This is the file that records the team's positions, at `~/.claude/plugins/config/claude-for-legal/ai-governance-legal/CLAUDE.md`. Claude confirms that the vendor governance positions are populated and reads two parts, `## Vendor AI governance` and `## AI policy commitments`. The second matters because vendor terms can't be consistent with a use restriction in the team's own policy if the team agreed to something different.
2. **Confirm the document type.** It may be an AI addendum, the AI provisions of a main agreement, or terms of service.
3. **Review term by term.** The steps name training on data, confidentiality of inputs, model changes, output IP, liability, incident notification, human review rights, use restrictions and audit rights.
4. **Check for an AI addendum gap.** This applies if a DPA (the agreement governing data protection obligations) exists but no AI addendum does.
5. **Compare with the team's AI policy** for consistency.

Expect four things back: a bottom line, the term-by-term review, recommended redlines, and routing for the case where the vendor won't move.